**`situate_context(doc, chunk)` (Anthropic Python SDK)**

`situate_context` generates the context for one chunk in the Claude Cookbook contextual retrieval guide (September 13, 2024). It calls `client.messages.create` with `max_tokens=1024` and `temperature=0.0`, sending one user message made of two text blocks. The first holds the full document and is marked for prompt caching; the second holds the chunk prompt and has no `cache_control`. The two templates wrap their text in `<document>` and `<chunk>` tags.

```python
def situate_context(doc: str, chunk: str) -> str:
    response = client.messages.create(
        model=MODEL_NAME,
        max_tokens=1024,
        temperature=0.0,
        messages=[
            {
                "role": "user",
                "content": [
                    {
                        "type": "text",
                        "text": DOCUMENT_CONTEXT_PROMPT.format(doc_content=doc),
                        "cache_control": {"type": "ephemeral"},
                    },
                    {
                        "type": "text",
                        "text": CHUNK_CONTEXT_PROMPT.format(chunk_content=chunk),
                    },
                ],
            }
        ],
    )
    return response
```